# Worked example: finishing a Chain 5 run in Claude for Manufacturing

Suppose a Chain 5 run of the Claude for Manufacturing plugin is reaching its end. Under the plugin's shared file `command-center.md`, this one run yields two command-center pages, the pages that a run feeds. They have different audiences and stay separate artifacts.

**Page one, Quality.** The quality half of Chain 5 supplies the corrective action record. Its destination is the Quality Register, a live dashboard of open corrective actions that Chain 2 also feeds and that the `ncr-writeup` and `root-cause-capa` skills write. The NCR (nonconformance write-up) and the 8D report appear by reference. "Attaches the NCR" means that the page carries the NCR's identifier and enough of its content to be useful, so a reader can find the full record. Nothing is uploaded anywhere.

**Page two, Supply Chain.** The sourcing half supplies the supplier signal and the sourcing package. This page is offered in the conversation for the user to place.

**The endings.** Every command-center page ends with a Published line or an Offered line, and this applies to both pages, not only the first in the run.

- If the Quality publish succeeded, that page closes with the dashboard's name and URL.
- If it did not, the Quality page closes with a placement line and also says "The dashboard was not updated: [reason]." The run carries on, and the skill does not offer to publish later.
- In either case, the Supply Chain page closes with its placement line: "save it over yesterday's", or where the last one lives.